# A mentoring conversation about data handling status

*A new engineer and a senior colleague discuss self-hosted sandboxes, the beta Claude Managed Agents feature that runs an agent's tool calls on your own infrastructure.*

**New engineer:** If the tools run on our servers, I'd guess the feature counts as zero data retention.

**Senior:** It doesn't. Self-hosted sandboxes are listed as not eligible for zero data retention, or ZDR. One exception exists, which is self-hosted Managed Agents under Legacy ZDR.

**New engineer:** Does that exception carry over to HIPAA?

**Senior:** No, it sits on the ZDR side only. The HIPAA status is not eligible, and it applies to all Managed Agents sub-features. Self-hosted sandboxes are one of them, so moving tool execution to our hardware leaves HIPAA eligibility where it was.

**New engineer:** Why doesn't self-hosting settle the data question? The files are ours.

**Senior:** Execution moves, but Anthropic keeps running the agent. Tool inputs and outputs still flow to Managed Agents so the model can see results and choose what to do next.

**New engineer:** Which API calls fall under that status?

**Senior:** Three endpoints: `/v1/agents`, `/v1/sessions`, and `/v1/environments`. Agents, sessions, and environments are all covered, under the same HIPAA and ZDR terms I just gave you.

**New engineer:** And security? Is that now entirely our job, or still Anthropic's?

**Senior:** Neither answer fits. The security model for self-hosted sandbox environments is a shared responsibility model, so each side has a part in it.